A developer on an Apple silicon Mac sees two containers appear for each sandbox and wonders why the gateway has to run in a container too.

Running the openshell-policy reference (anthropics/claude-quickstarts) end to end on NVIDIA OpenShell 0.1.2's docker driver, under Docker Desktop on Apple silicon, showed this layout. The workload container runs non-root, with no capabilities and `network_mode=none`. A separate supervisor container runs as `nobody` on a read-only root with host networking, and dials the gateway on the Docker host's loopback.

On Docker Desktop that loopback belongs to the Linux VM, and the Mac cannot reach it. For that reason the reference uses a containerized gateway and an ops container, found in `stack/openshell/` and `scripts/ops`. The developer should use those instead of expecting to reach that loopback from macOS.